# Questions about slash commands in the MCP course CLI

These answers cover the example command-line interface (CLI) in Claude Academy's Introduction to Model Context Protocol course, which is used to test prompts from a Model Context Protocol (MCP) server written in Python.

**Where do the commands that appear after `/` come from?**
They are the MCP server's available prompts. Typing a slash makes the CLI display them as commands.

**What is a prompt in this sense?**
It is a set of user and assistant messages, defined by the server, that MCP clients can use.

**How is such a prompt created?**
The server author defines it with the `@mcp.prompt` decorator on a Python function. That function returns formatted messages, ready for the AI model.

**Why does a list of files appear after I select "format"?**
The "format" prompt works on a document, so the CLI asks which of the available documents to use. A finished entry looks like `/format plan.md`.

**What is sent once I have chosen a document?**
The CLI sends the complete prompt to Claude. Claude receives the formatting instructions together with the document ID.

**How does Claude get the text of the document?**
It uses the available tools. Given the ID from the prompt, Claude fetches the document's content with those tools and then processes it according to the instructions.